Before connecting GitHub, Viktor, a curious DevOps engineer, wants to know where his login goes. If Claude runs commands on a remote machine and pushes branches from it, does his token sit on that machine?

For Claude Code cloud sessions in Anthropic-hosted environments, it doesn't. A cloud session is a Claude Code session running on cloud infrastructure, and in these environments his GitHub credentials stay encrypted on Anthropic's servers. They never enter the session's VM, the virtual machine where the session runs.

Cloning and pushing still work because GitHub operations from the VM go through the GitHub proxy, which attaches the credential on the server side. Viktor only has to connect GitHub, either by authorizing the Claude GitHub App or with `/web-setup`. This description covers Anthropic-hosted environments, which is the default infrastructure unless a session is routed to an organization's self-hosted environment.